`compact-2026-09-04` enables on-demand compaction, requested with `"compaction": {"type": "summarize"}`. Its append-only form, in which thinking in the turns kept after the summary stays valid, exists on five platforms: the Claude API, Claude Platform on AWS, Google Cloud Vertex AI, Microsoft Foundry and Claude in Amazon Bedrock (`bedrock-mantle`). Model support for this beta form differs between them. Any model that the docs do not list for a platform should be treated as unsupported there; Claude Fable 5.2, Claude Mythos 5.2 and Claude Mythos 5.1 on Amazon Bedrock are examples.